`modal_sandbox_webhook.py`, the webhook app in the Modal self-hosted sandbox demo of Anthropic's claude-quickstarts repository, does not start a Sandbox for every work item it drains from the self-hosted environment's queue. A work item whose environment is wrong, or whose ID has the wrong shape, is skipped. When a session already has a live Modal Sandbox, the app reuses that Sandbox. The file lives in `managed-agents/self-hosted-sandboxes/modal`.